**Spacing results for one async tool call (Claude Messages API)**

An async tool call receives several `tool_result` blocks over time: first a `running` result, then late results. Any two results for the same call need a response from Claude between them. If a result becomes ready while a request is in flight, send it in the message after the response to that request. A second `user` message doesn't separate two results, because the Messages API merges consecutive `user` messages.